API errors that end a subagent early are kept apart from subagent results in the Claude Agent SDK. A subagent is a separate agent instance spawned by the main agent to work on a focused subtask and return a final report. If an API error such as a rate limit stops the subagent before it finishes, that error is never delivered as the subagent's result.